**Can Claude Code's dataviz skill use APCA for contrast, or is it WCAG only?**

It accepts APCA as of Claude Code 2.1.309. That release updated the bundled dataviz skill to take APCA as a measure of text contrast, while keeping WCAG 2 ratios where AA conformance is required.

The skill's palette validator scripts gained a function for the new measure:

```
apca(text, background)
```

The same update lets the skill say whether a label placed inside a colored chart fill should be white or near-black.